Agents at an e-commerce analytics firm work through large sessions, so the team increased two size limits after upgrading. They're now preparing to go back a version and wonder whether those larger numbers should come along.

For self-hosted Claude Managed Agents, the answer depends on the destination. The two session-size settings are `limits.max_event_read_bytes` and `limits.max_model_request_bytes`. If you raised either one, copy its value into the old release's files, because a session that has outgrown the old release's limits ends permanently at its next turn.

Releases 0.16.x and earlier are the exception: they won't start with either setting present, so skip the copy for them. If the firm rolls back to 0.17.0, it carries both raised values over. If it rolls back to 0.16.x, it leaves both settings out.